**Short answers with large output counts**

A product analyst, Sam, notices that a math-checking feature returns brief answers while its output token counts are high. He wants to know how much went to reasoning, and he wonders whether to add that amount on top when working out billed tokens.

The Claude Messages API response has `usage.output_tokens_details` (object or null), a read-only breakdown of output tokens for observability. Its `thinking_tokens` field shows how many billed output tokens went to internal reasoning, which may have been summarized before being returned.

```json
{"usage": {"output_tokens": 1500, "output_tokens_details": {"thinking_tokens": 1200}}}
```

Sam should not add the two numbers. `usage.output_tokens` remains the inclusive, authoritative total used for billing, and `thinking_tokens` is always less than or equal to it. Subtracting gives an approximation of the non-reasoning output, about 300 tokens in this example.